**Q: Building a to-do mod for Claude Code. One big list under one `$.store` key, or a key per item?**

Use a key per item. Local Claude Code sessions on one machine that run your mod share a single `$.store`, the mod's saved key-value data. `$.store.set` changes only the key you pass it, so sessions writing different keys don't overwrite each other:

```javascript
// Session A
await $.store.set('todo-1', 'Fix the build')
// Session B
await $.store.set('todo-2', 'Update the docs')
```

Both items survive. With the whole list under one key, each session would read it, change it, and write it back. That `get` then `set` sequence isn't atomic, so the second write could replace the first. Separate keys help only while sessions write different keys; two sessions changing the same item still race.